**Learning an agent SDK without writing code**

A VP or Director who knows LLMs and can work in a terminal, but who may be out of practice with production code, can still learn how agents are put together. The approach is a flip, run and observe loop in place of a write and debug loop: participants decide which toggle to set, which tool category to use and what prompt to give. Any `@tool` decorator or `AgentDefinition` object is already written and is there to be read. This is how both sessions of `anthropics/agent-sdk-workshop`, the Python Claude Agent SDK workshop, are designed.